Civ Pro, Evidence, Con Law and Contracts are the MBE subjects that, by the account of Anthropic's claude-for-legal study-plan skill, have historically appeared most, though high-yield does not mean guaranteed to be tested. With under four weeks left, those four receive the lion's share of time under an 80/20 approach, while narrower subjects are held to minimum viable coverage. Claude is told to warn the student directly: "the plan prioritizes high-yield topics over full coverage. You will leave gaps." The skill's name for this setting is cram mode.